# Worked example: writing a `skills/list` entry

A server author wants to publish a refunds skill under the MCP Skills Extension (SEP-2640, created 2026-04-23, Final status), which carries Agent Skills over the Model Context Protocol. The skill has two files, `SKILL.md` and `examples/email.md`. Its entry in the `skills/list` result looks like this, with digests shortened for display:

```json
{
  "uri": "skill://acme/billing/refunds/SKILL.md",
  "frontmatter": {
    "name": "refunds",
    "description": "Process customer refund requests per company policy",
    "license": "Apache-2.0"
  },
  "resources": [
    {
      "uri": "skill://acme/billing/refunds/SKILL.md",
      "digest": "sha256:b2c3d4e5...",
      "size": 3871
    },
    {
      "uri": "skill://acme/billing/refunds/examples/email.md",
      "digest": "sha256:c3d4e5f6...",
      "size": 962
    }
  ]
}
```

**Frontmatter.** The author converts the YAML frontmatter of `SKILL.md` to JSON verbatim and keeps every field. The Agent Skills specification requires `name` and `description`, so those always appear, while `license` passes through unchanged. The JSON object MUST match the file's frontmatter in content.

**URI.** The last segment of the skill path, `refunds`, MUST equal `frontmatter.name`, and it does here.

**Resources.** Every entry needs this field, either as an array of `{uri, digest, size}` triples or as the string `"dynamic"`. The array is what a host verifies and what a user's approval binds to. An entry that omits the field or holds any other value is invalid, and hosts MUST NOT load it.

**Completeness.** The array names each file exactly once. Its first item repeats the top-level `uri` because `SKILL.md` needs its own digest and size listed. Every `uri` in the array MUST point to `SKILL.md` or to a file inside the skill's directory, so a file stored elsewhere cannot be listed.